**Finding, relocating and tracing the fraud skill's reference data**

Someone who wants the reference data of the anthropics/healthcare fraud-detection skill somewhere other than under `~/.claude/data/healthcare` sets `$CLAUDE_HEALTHCARE_DATA`, which replaces that parent directory. To learn where a table came from, which release it is, how many rows it has and when it was fetched, they read the sourceUrl, release, rows and fetchedAt fields in `reference.meta.json`. The named tables themselves all live beside that file, in one DuckDB database:

```
~/.claude/data/healthcare/fraud-detection/data-cache/reference/<q>/reference.duckdb
```